A little extra latency may show up on reads and writes of data stored at Anthropic once your own key protects it. The cause is that your key stays in your key management service (KMS), so Anthropic makes a call out to that service and back each time a data key has to be encrypted or decrypted with it. These round trips are the wrap and unwrap steps of customer-managed encryption keys (CMEK).